Picture a server certificate that you issued for an MCP tunnel in Claude Enterprise, signed by a second certificate authority (CA) that the tunnel's root had signed in turn. If that second CA was never added to the tunnel, the certificate misses the requirement, because a direct signature is needed. The signer must also be neither revoked nor expired. A CA that is added, unrevoked, and unexpired is called active on the tunnel.